**Session 1 of the Claude Cookbook memory tool tutorial: the flagged lines**

Session 1 of the Claude Cookbook memory tool tutorial, published May 22, 2025, is a code review run in Python with `claude-sonnet-4-6`. The memory tool lets Claude keep notes in files under `/memories` for later conversations. In this session the user submits a multi-threaded web scraper whose result count changes between runs, and Claude Sonnet 4.6 marks two calls inside `scrape_urls()` as not thread-safe:

```python
if "error" in result:
    self.failed_urls.append(result["url"])  # ⚠️ NOT THREAD-SAFE
else:
    self.results.append(result)  # ⚠️ NOT THREAD-SAFE
```